**Changing a recurring Claude task**

After you've asked Claude to run something on a schedule, such as a weekday Slack summary, you may want to edit it. Do this on the web or in Claude Desktop. Go to claude.ai/scheduled-task, or look in the left sidebar or under **Explore** and select **Scheduled**, then open the task itself. These steps are for the unified Claude experience, which merges chat and Cowork and covers Pro, Max, and Ultra plans as well as Team and Enterprise plans that have **Chat and Cowork unified** enabled.